**Q: My understanding is that if the same question is listed on two prediction market platforms, the Lukka connector lets Claude line them up against each other. Have I got that right?**

That's correct. Lukka Prediction Markets Data MCP, a connector in the Claude marketplace, normalizes venues behind one interface, meaning data from different platforms arrives through the same access point in a consistent form. Its listing gives this as the reason the same question listed on two platforms can be compared side by side. Kalshi and Polymarket are among the venues it covers, so a question that appears on both is a case where the comparison applies. Comparing implied probabilities across venues is one of the typical uses the listing names.